**Quick one: can I reconcile an invoice against the cap on a Claude Managed Agents session budget?**

Not directly, if you have a discount. The session budget measures list cost, which is the session's consumption priced at public list rates. Your contracted price plays no part in enforcement. With negotiated discounts, the session still pauses with `stop_reason: budget_reached` when the list-price total reaches the cap, and what you are billed may be lower than that total. A cap of `"4000"` (cents, so $40.00) therefore pauses the session at $40.00 of list-price usage, whatever your rate. Choose the amount in list-price terms rather than in terms of what you expect to pay.